**Q: On my feature branch, the diff pane in Remote Control shows committed work, but on the default branch it shows only uncommitted edits. What's the rule?**

With Claude Code Remote Control, a device connected to a session on your machine has a diff pane that shows your changes when the session's directory is in a git repository. Its contents depend on the branch.

On a branch that split from the repository's default branch and has commits ahead of it, the pane shows the changes since the split, with your uncommitted edits included. That explains your feature branch.

If the repository has a remote named `origin` and you are on the default branch, or on a branch that isn't ahead of it, the pane shows only uncommitted changes.